**Q: A colleague told me NRI was the first Japanese firm to get AWS's generative AI credential. True?**

Yes, according to Anthropic's case study. It states that Nomura Research Institute (NRI) became the first company in Japan to obtain the AWS Generative AI Competency. The same case study describes NRI as the only one providing Gen AI-specific consulting and system integration services, a claim that reflects the situation when the case study was written. NRI's connection to AWS also shows in its Claude work, since the firm implemented its Japanese document review system with Claude in Amazon Bedrock.